For recordings, the `zoom-general` skill in the partner-built Zoom plugin of anthropics/knowledge-work-plugins indexes four guides. "Video SDK Bring Your Own Storage" configures Video SDK cloud recordings to write directly to your own S3 bucket. "Recording Download Pipeline" automates recording retrieval and storage pipelines. "Raw Recording" captures raw streams for custom recording and processing pipelines. "Recording & Transcription" manages post-meeting recordings and transcript workflows.